**The `---` block at the top of skill files**

*Q: I put a title line above the dashes in my Claude Code skill file so it looks nicer. Is that okay? And what is that dashed block anyway?*

A: Remove the title, because the opening `---` must be the first line of the file. The block is called frontmatter: YAML settings placed between an opening `---` line and a closing `---` line at the very top of a Markdown file.

```markdown
---
description: Summarize the changes in a branch
---
List the changed files and explain each change.
```

Skills, subagents, output styles and rules all read their configuration from it, and they treat whatever follows the closing `---` as the instructions. The accepted fields differ by file type: a skill has `description`, for example, and a subagent has `tools`.